**Is the Verdicts part of the single-agent-loop-kit plan just one label per agent?**

No, each verdict comes with its support. In Anthropic's single-agent-loop-kit repository, the Verdicts section of the `skill/templates/PLAN.md` template is a table with five columns:

```
| Agent | Verdict | Why, in one sentence | Evidence | Confidence |
```

Every agent therefore gets a verdict, a one-sentence reason, the evidence and a confidence level. Below the table sits a separate list for the glue that goes away as subagents fold, where folding means turning a subagent into a skill and tools in the main agent. The template names four kinds of glue: routers, classifiers, planners and context passing.